**Cost levers for Claude agents other than switching models?**

There are three. Use prompt caching to reduce what you pay for repeated context. Send tasks that aren't time-sensitive through the Batch API. Track token consumption so that you can spot where optimization is possible; the Claude Console offers usage tracking.

The first two can be combined, since Batch API and prompt caching discounts stack. Two cautions apply. The price of a cache read differs by model, so calculate savings from your own model's rate. And the Batch API discount isn't available for Claude Managed Agents sessions, which are stateful and interactive and have no batch mode. For high-volume agent applications, Anthropic's enterprise sales team can discuss custom pricing.